**Q: I assumed the 30-day retention workspace is only for customers who fail the ZDR eligibility check. Does anything else go there?**

One more kind of traffic does. On the models that your Platform Zero Data Retention terms cover, requests split into two groups. Eligible end customers go through a workspace with zero data retention (ZDR), and end customers who aren't eligible go through a separate workspace with 30-day retention.

The addition concerns an eligible end customer who serves Claude to their own customers. Only that company's internal use can get ZDR. Its other requests belong in the workspace with 30-day retention, so a single eligible end customer can have traffic in both workspaces.